**Q: I'm new to hiring. If an applicant mentions a disability in their resume, will Anthropic's small-business plugin factor that into its score or note it for me?**

It is instructed to do neither. The plugin's shared file `small-business/shared/personal-data.md`, in the anthropics/knowledge-work-plugins repository, says medical, disability, leave-reason and protected-class details are not carried into any score, note or output. This holds whether the details show up in a resume, a time-off request or a ticket. The file also says the fair-screening rules of the plugin's `hiring-screener` skill apply. A disability mentioned in a resume and the reason given on a time-off request are treated alike under this rule.